**Q: Our group is on Claude's Team plan, and I've been using Claude for a long while. My understanding is that documents and spreadsheets requested through voice mode sit outside the usage limits. Have I got that right?**

No, they count. Anthropic's changelog entry on giving Claude tasks in voice mode, dated December 11, 2026, states: "Tasks count toward your usage limits." A presentation, document, or spreadsheet that you ask Claude to make or update by voice therefore counts toward your limits. Your plan does qualify for the feature. Giving Claude tasks in voice mode is in beta on four plans: Pro, Max, Ultra, and Team.